**Where the warning goes on the turn before a call cap**

On the turn before an agent loop on the Claude API hits its limit on calls, the application has two places to put a warning: in a new message, or appended to the end of every tool result returned in that turn (the in-message form). These placements mirror how elapsed time is shown to the model. The warning is known as a last-call message. Some models read application text inside or straight after a tool result as a possible prompt injection, so check the target model's behavior first.